**Manual mode review in Claude Desktop on an LLM gateway**

**Manual** mode in the Claude tab of Claude Desktop asks for a safety review from the model provider behind the organization's LLM gateway, starting with version 19.28495.1. This is the provider review that Auto mode sessions request by default, in which the provider checks Claude's actions and returns a decision called a verdict. The behavior depends on the tab. A Code session in **Manual** mode doesn't ask for a review of its shell commands, so among Manual mode sessions the request comes from the Claude tab.